Claude for Microsoft 365 is available to use in Claude Enterprise. Some of its features, however, are in beta and are not covered under Anthropic's Business Associate Agreement (BAA), the agreement that covers Anthropic's HIPAA-ready services. An administrator who enables Claude for Microsoft 365 takes on responsibility for making sure that the organization's workforce uses it in compliance with applicable legal obligations.